Before a sales call, a seller benefits from knowing how much say each person from the other company has in the buying process and what role they play in it. Claude looks at that for each external attendee, along with the person's own activity, any recent signals pointing to current priorities and, if one exists, a persona from Spark, a Common Room research source. This is Step 3 of the Common Room plugin's call-prep skill, which follows the contact-research skill for the work.